Logs from a concert venue's seating assistant show the same two words on every sign-in attempt: `Authentication failed`. The on-call engineer prints the whole response body, hoping for a hint, and gets only a `401` with an `authentication_error`.

The assistant runs on AWS and uses Workload Identity Federation (WIF), which exchanges an AWS-signed identity token for a Claude API access token. A failed WIF exchange can return exactly this opaque response, so the body does not explain why the token was refused.

The deny reason appears in the Claude Console, on the authentication history page at `https://platform.claude.com/keys/workload-identity?tab=history`. The engineer should read the reason there before changing any settings. When tokens come from AWS STS, the most common AWS-side cause is an `iss` mismatch: the account's STS issuer URL must match the registered `issuer_url` exactly.